**Q: I've run our clinic's orientation for years. With the legal-clinic plugin onboarding students now, I can drop my session, can't I?**

No, keep it. The `/ramp` skill in the legal-clinic plugin, from Anthropic's claude-for-legal repository, does not replace the professor's orientation. The work is divided: `/ramp` covers procedures and tools, teaching them interactively from the handbook and other materials you uploaded at setup. The professor covers judgment, strategy, and "the things you only learn by watching someone good do it." What `/ramp` takes on is the procedural material that traditionally costs students weeks of reading PDFs and brings professors the same questions every semester.